**For `list_tabs`, do I format the tab list as text myself?**

No. With Claude's browser use tool (`browser_toolset_20260801`), the Claude API renders the results of the tab-management members from the `browser_state` block, the structured report of open tabs. A successful `new_tab`, `switch_tab`, `close_tab` or `list_tabs` result must have `content` that is exactly one such block, with no text or image beside it. A `new_tab` result must also contain exactly one `tab_opened` matching the active tab. Any other shape fails with `invalid_request_error`. Valid `content` for `new_tab` looks like this:

```json
[
  {
    "type": "browser_state",
    "tabs": [
      { "tab_id": "tab-1", "title": "Documentation", "url": "https://example.com/docs" },
      { "tab_id": "tab-2", "title": "Pricing", "url": "https://example.com/pricing", "active": true }
    ],
    "state_changes": [{ "type": "tab_opened", "tab_id": "tab-2" }]
  }
]
```